**A false alarm caused by a reused checkpoint**

A verification run reports that the newest Access Transparency events are not covered by the organization's transparency log, yet the log has grown to include them. One cause is an outdated log size: the verifier took a cached checkpoint (the log's signed statement of size and root hash) for the current one. The remedy in this beta Compliance API feature is to keep checkpoints out of every cache and to fetch the latest directly from `GET /v1/compliance/transparency_log/checkpoint`.